To read the guidelines for Anthropic's Bug Bounty Program, the address to visit is https://hackerone.com/anthropic, which is Anthropic's program page on HackerOne. That location is given in the security policy (SECURITY.md) of the GitHub repository anthropics/claude-code-playground, under the heading "Reporting security issues", after the request that validated vulnerabilities go through HackerOne's submission form.